**Attaching refusal fallback middleware to just one request**

*We share a single Go client with a Bedrock option across many handlers. Only one handler calls Claude Fable 5.2, so I'd like to add the fallback middleware on that call alone. Will that work?*

It won't, and you will get no error telling you so. When the client uses a `bedrock.With...` or `vertex.With...` option, the middleware silently does nothing on a single call, and equally when it is listed after that option. Pass it to `anthropic.NewClient` first:

```go
client := anthropic.NewClient(
    option.WithMiddleware(betafallback.BetaRefusalFallbackMiddleware(...)),
    // the bedrock.With... or vertex.With... option goes here, after it
)
```

The middleware comes from `lib/betafallback` in the Claude Go SDK. It is the client-side refusal fallback, meant for platforms where the server-side `Fallbacks` parameter isn't documented.